It took 0.54 seconds to turn a recording of "Hello, Claude." into text in the sample run of the Claude Cookbook's ElevenLabs voice assistant notebook. That text, read from `transcription.text`, is what the notebook sends on to Claude. The Python code moves the in-memory audio buffer `audio_data` back to its start, then passes it to ElevenLabs' `scribe_v1` model through the client's `speech_to_text.convert` method, timing the call:

```python
audio_data.seek(0)
start_time = time.time()
transcription = elevenlabs_client.speech_to_text.convert(file=audio_data, model_id="scribe_v1")
end_time = time.time()
transcription_time = end_time - start_time
```